**Controlling what users can start an artifact from**

An admin of a Claude Team or Enterprise organization may want people to start decks and docs but not, say, animated explainers. That choice is made one starting point at a time, in the Templates list at Organization settings > Artifacts. Work that users have already created from a template isn't impacted when the admin later switches that template off, so a deck made earlier with Slides is left as it was.